**`remoteFileDownloads` set to `all`**

`remoteFileDownloads` is a Claude Desktop setting that affects which files people can save from SSH hosts and WSL. For third-party (3P) deployments, v19.28495.1 (2026-12-15) widened the value `all`: it began to let people also save script files such as `.js`, `.ps1`, and `.bat`. The value still doesn't cover every file type. Programs and installers such as `.exe` are refused.